# Design note: showing spend limits on an admin dashboard

This note covers an internal dashboard built on the Claude API's beta spend limit objects, as returned with a spend limit increase request. The response carries both a configured limit and an effective limit, and the dashboard treats them as two separate things.

**Configured limit (`spend_limit`).** This object, with an ID of the form `spl_...`, is a cap on metered spend for one scope and one period. Its `amount` is in the minor unit of `currency`, the ISO 4217 code of the organization's billing currency. We do not label a `null` amount as unlimited. It means only that this scope has no numeric cap configured, so the dashboard points to the effective report.

**Effective limit (`spend_summary`).** This is a per-member row of the effective-limit report, `GET /spend_limits/effective`. Here a `null` amount means that no limit applies for that row's `period`. Each period resolves independently, so a member with no daily limit may still have a monthly cap. The label therefore names the period.

**Spend so far (`period_to_date_spend`).** The value is a decimal string in minor units (cents for USD) with up to three decimal places, for example `"12050.5"`, since metered usage is not rounded to whole cents. We parse it as a decimal. A value of `"0"` also appears when the reading is temporarily unavailable, so the dashboard does not treat it as proof of no spend.

**Enabled state (`is_enabled`).** This read-only flag is `false` on an `organization` limit when extra usage is switched off for the organization. The dashboard keeps showing `amount`, which is retained and applies again once extra usage is back on. Every other limit always reports `true`.